An event planner has finished a diagram of a conference's check-in flow. The venue wants a link, the printer wants a picture file, and her co-organizers have left remarks on the document that she has not read yet.

Five tools in the Lucid connector, which is listed in the Claude marketplace, cover sharing, export and comments on Lucid documents. The link for the venue corresponds to `lucid_create_document_share_link`. The picture file corresponds to `lucid_export_document_as_PNG`, whose name spells PNG in capitals. A separate tool, `lucid_fetch_item_image`, fetches an item's image. For the remarks there are two tools: `list_document_threads` lists a document's threads, and `list_document_thread_comments` lists the comments in a thread. Those two names carry no `lucid_` prefix, unlike the other three. Sharing is one of the actions the listing says users can perform right within Claude.